The head of community for a gaming forum needs abusive posts flagged as they arrive, and he wonders which Claude model Anthropic intended for work where delay matters. In its December 3, 2024 announcement, Anthropic pointed to the latency-optimized version of Claude 3.5 Haiku, which runs on AWS Trainium2 chips in Amazon Bedrock.

Anthropic called this version "the ideal choice for use cases ranging from code completions to real-time content moderation and chatbots." His task, real-time content moderation, is one of the three uses named. The reason Anthropic gave was speed: enabling latency optimization lets Claude 3.5 Haiku deliver up to 60% faster inference, by Anthropic's account without compromising accuracy. The option was in public preview when announced, with the Amazon Bedrock console as the place to begin.